Signing up for Claude Models on Google Cloud (Anthropic managed), the Claude API run by Anthropic and accessed through a Google Cloud project, produces a brand-new Anthropic organization for that project. The setup doesn't reuse an organization that the company already holds with Anthropic. This applies to every existing Anthropic organization, and a Claude Enterprise organization is no exception: it stays separate from the one that setup creates.